`organic-traffic-insights` is a skill in the Windsor.ai for Organic Traffic plugin for Claude. The plugin's listing says it reports, ranks, compares and trends organic search and website traffic through Windsor.ai. It works across multiple sources, among them Google Search Console, Google Analytics 4 (GA4), Google Business Profile, Bing Webmaster Tools, PageSpeed Insights and Semrush.